**Q: I'm writing a linter for our Claude tool configs. What should it check on each entry?**

Client tools are listed in the top-level `tools` parameter of a Claude API request, and each definition includes three fields:

- `name`: the tool's name.
- `description`: detailed plain text on what the tool does, when to use it and how it behaves.
- `input_schema`: a JSON Schema object for the expected parameters.

Test `name` against `^[a-zA-Z0-9_-]{1,128}$`. That pattern permits letters, digits, underscores and hyphens, from 1 to 128 characters. `search_orders` and `search-orders` pass, whereas `search orders` fails on the space and `orders.search` fails on the dot. Have the linter tolerate the extra fields `strict` and `input_examples`, which a definition can also carry.